Kenji maintains a refund-review agent whose system prompt is mostly a thick rulebook. To shrink each request, he wants to remove the rulebook and let Claude look up chapters on demand.

This pattern is called tool wrapping: the manual sits behind a tool such as `read_manual`, and the system prompt stays lean. It is cheap but can lose accuracy. In the Claude Cookbook's cost-optimization eval (August 9, 2026, Sonnet at medium effort, cached), it cost about $0.021 per task and scored 9/10 in both trials. Through a tool, the model sees only the parts it thinks to fetch. On borderline escalation cases it can decide from a partial reading or run out of turns paging through the manual.

Keeping the manual in the system block with an explicit `"cache_control": {"type": "ephemeral"}` breakpoint cost about $0.022 and scored 10/10, so Kenji should test that option as well.